**`chat_cowork_unified`**

`chat_cowork_unified` is a value of `BetaAnalyticsUsageCostProductFilter` in the Claude platform's beta organization Analytics API. It stands for Chat and Cowork unified, which is Cowork's features inside claude.ai chat. When a member has it turned on, that member's chat and Cowork usage is reported under `chat_cowork_unified` instead of `chat` or `cowork`. The value is accepted as a filter only where Chat and Cowork unified is available.